Intercompany work is due the same day every close, so it suits automatic runs. In Claude Cowork a customized skill such as `/journal-entry` can process the newest subledger exports on a timetable and write the reconciliation workbook and journal entry (JE) draft to the close folder:

```
/schedule Every Monday at 9am, if new subledger exports are in FY26-Close/Intercompany, run /journal-entry against them and write the recon workbook and JE draft to that folder.
```

There are two routes to this feature: Scheduled in the Cowork sidebar, or the `/schedule` command in the prompt.